A bike repair shop owner returns from a trip and tells Claude to queue up the campaign he approved late. He suspects that a date or two on the calendar is already behind him.

The canva-creator skill in Anthropic's Small Business plugin sets a check for this moment. Before calling HubSpot's `POST /social/posts`, Claude compares each `scheduledAt` value, the time a post is scheduled for, against the current UTC time. The reason given in the skill's gotchas file is that HubSpot rejects posts dated in the past with a validation error.

If any post date has passed, Claude surfaces it to the owner and asks whether to skip or reschedule the post. The skill's sample wording is: "The post scheduled for April 30th has already passed. Should I skip it, or reschedule it to next week?" The shop owner then decides what happens to that post.